To make an agent in Managed Agents generate output tokens more quickly, edit the agent's model object so that it includes `speed: "fast"`. That differs from a Messages API call, where the same setting is a parameter of the request itself (Python SDK):

```python
client = anthropic.Anthropic()

message = client.messages.create(
    model="claude-opus-5-5",
    max_tokens=4096,
    speed="fast",
    messages=[{"role": "user", "content": "Summarize this changelog"}],
)
```

Either placement opts in to Claude's fast mode on a supported model. On Microsoft Foundry, a Messages API request omits `speed` because the deployment sets it.